**Q: I've never done PKCE. How do I produce the state, verifier, and challenge in Python for Claude Platform Linked billing?**

The standard library is enough. The code verifier is a random secret that proves your back end started the approval, and the code challenge is its SHA-256 hash in URL-safe base64 with the `=` padding removed:

```python
import base64
import hashlib
import secrets

state = secrets.token_urlsafe(32)
code_verifier = secrets.token_urlsafe(64)
code_challenge = base64.urlsafe_b64encode(
    hashlib.sha256(code_verifier.encode()).digest()
).rstrip(b"=").decode()
```

Send `state` and `code_challenge` in the pushed authorization request to `auth.claude.com`, with `code_challenge_method` set to `S256`. Store `state` and `code_verifier` on your back end for the callback check and code exchange. Linked billing is currently in beta.